**Default query scope when researching accounts in Common Room**

By default, account research queries in Common Room stay within the segments that belong to the person asking, known as "My Segments", and they widen when that person requests a broader view. To apply this default, Claude needs the user's segments, which arrive together with their title, role and personas in the `Me` object. Fetching that object is Step 0 of `account-research`, a skill in the partner-built Common Room plugin.